Two services at a freight brokerage handle which code repositories Claude in Slack may edit and which it may only look at. One is written in Java, the other in Go, and the developers keep copying the wrong field names between them.

In the Claude Tag API (beta, Claude Enterprise organizations only), a Bundle keeps two repository lists: a write access list and a read-only list. Their names vary by client:

| List | Field | Java, PHP | C#, Go |
| --- | --- | --- | --- |
| Write access | `repositories` | `repositories` | `Repositories` |
| Read-only | `read_only_repositories` | `readOnlyRepositories` | `ReadOnlyRepositories` |

The Java service therefore uses `repositories` and `readOnlyRepositories`, while the Go service uses `Repositories` and `ReadOnlyRepositories`. The plain name `repositories` means write access specifically, not every repository that the Bundle holds.